# Triage list: which late-summer 2026 Claude Platform changes need an edit?

A maintainer can sort these changes by the work each one creates.

## No edit needed

**C2PA Content Credentials (September 1, 2026).** Supported image, video, and audio files that Claude produces through the code execution tool carry these credentials when retrieved through the Files API on the Claude API. Requests and response handling stay as they are.

## Edit the request

**Forced tool choice (September 1, 2026).** Claude Fable 5.1 and Claude Mythos 5.1 launched without support for `tool_choice` types `any` and `tool`, which return a 400 error. The types `auto` and `none` behave as before. Code that needs tool inputs guaranteed to match a schema should move to strict tool use or structured outputs.

**Version header (September 1, 2026).** The guides for the Compliance API, the Claude Enterprise Analytics API, and the Claude Enterprise endpoints of the Admin API (user management and spend limits) began showing `anthropic-version`. Send it on every request to these endpoints, as in the rest of the Claude API.

## Reread the code

**Skills client (August 27, 2026).** In Python SDK 1.2.0, TypeScript SDK 0.122.0, Go SDK 1.68.0, Java SDK 2.59.0, Ruby SDK 1.67.0, and C# SDK 12.44.0, `client.beta.skills` dropped the `skills-2025-10-02` header and adopted the shapes of `client.skills`. A call to `client.beta.skills.delete()` takes all of a Skill's versions with it. Requests that keep the header keep the beta shapes.

## Check eligibility first

**Claude Mythos 5.1 (September 1, 2026).** `claude-mythos-5-1` launched for Project Glasswing participants. It requires 30-day data retention, and use under zero data retention needs Anthropic's express authorization.